`mount` and `namespace` are optional HashiCorp Vault settings in the `secret_store` section, which tells a self-hosted Claude Managed Agents server where to keep vault credential secrets. They belong to a group of values that should be chosen once, along with `type`, `prefix`, `region`, `project`, and `vault_url`. Edit any of them and the server no longer finds the secrets that it wrote earlier. Pointing `address` at another Vault does the same, as does removing `secret_store` entirely. Only a return to the old values lets the server find those secrets again.